The reg-gap-analysis skill in Anthropic's ai-governance-legal plugin (anthropics/claude-for-legal) gives Claude an ordered procedure. First comes reading the team's practice profile:

```
~/.claude/plugins/config/claude-for-legal/ai-governance-legal/CLAUDE.md
```

Claude is told to confirm that the profile's regulatory footprint and use case registry are populated. After that it scopes the regulation to see whether it applies, extracts the requirements, diffs them against the current state recorded in that same file, and prioritizes the gaps it finds.